The `pptx` Skill is Anthropic's Skill for PowerPoint presentations. In the Claude Cookbook notebook "Claude Skills for financial applications" (October 15, 2025), its prompt opens with the number of slides, then goes slide by slide through titles, subtitles, metrics, bullets and chart types, and closes with a design note. An abridged version of the pipeline's prompt:

```text
Create a 3-slide quarterly metrics summary presentation:
Slide 1:
- Title: "Q4 2024 Metrics Summary"
- Subtitle: "Automated Reporting Pipeline Demo"
...
Clean, data-focused design.
```